Priya has the quickstart MCP server from the Claude docs running and wants one of its tools to show something clickable. She has put it off because she expects to set up a bundler and a front-end framework first.

An MCP App, meaning interactive UI that an MCP server renders inside a Claude conversation, doesn't have to start that way. The guide "Add an interactive UI to your MCP server" adds a one-tool MCP App to the quickstart server in plain JavaScript with no build step. If she later prefers a framework, the `examples` folder of the modelcontextprotocol/ext-apps repository on GitHub holds example implementations in vanilla JS, React, Vue, Svelte, and more. The MCP Apps Quickstart is a further step-by-step guide to building a first app.